The mount to `/etc/cma-server/ca.pem` gives self-hosted Claude Managed Agents on Docker Compose a private certificate authority when `.env` doesn't already set `SSL_CERT_FILE`. Place `ca.pem` beside `docker-compose.yml` and run `chmod go+r ca.pem`. Uncomment the mount in `docker-compose.yml`, and add it to the `cma-server` service's own `volumes:` list if there is one. Set `SSL_CERT_FILE=/etc/cma-server/ca.pem` in `.env`, then recreate the container:

```bash
docker compose up -d --force-recreate cma-server
```

The terminal must have no `ANTHROPIC_`, `CMA_`, `SSL_CERT_`, or proxy variables set, and the `COMPOSE_FILE` value or `-f` options must match those that started the stack.